The skill-development skill in the plugin-dev plugin (anthropics/claude-plugins-official) supplies one shell command for step 3 of its workflow, "Create structure":

```bash
mkdir -p skills/skill-name/{references,examples,scripts}
```

Here `skill-name` is a placeholder that the author replaces with the name of the new Claude Code plugin skill. The command makes the skill's directory under `skills/`, along with `references`, `examples` and `scripts` subdirectories for its supporting files.